Early drop-off from a weight management program costs three parties: the participant's health suffers, the employer pays for a benefit that never got the chance to work, and the provider loses retention. Coaches at one such provider faced a second strain, answering large volumes of repetitive questions while having to analyze data across systems just to understand one person. These pressures are the background to Wondr Health's decision to make onboarding the starting point for Wonda, its Claude-powered AI coach.